Priya runs platform engineering at a logistics company, and before a quarterly review she wants to know which of her team's Claude Managed Agents can start workflow runs whose plans make up throwaway helpers instead of using saved ones. The Anthropic Terraform provider (source address `anthropics/anthropic`, in public beta, so breaking changes may come) exposes this through its `anthropic_beta_agents` data source, which returns agents in the `items` list.

The attribute she needs is `items.multiagent.multiagent_20261001.workflows.enabled.inline_agents`. It is read-only and says whether a run's plan can define inline agents, which are agents that are not saved. Inside it sit two nested attributes, `disabled` and `enabled`, and neither one lists any fields of its own.

```text
items.multiagent.multiagent_20261001.workflows.enabled.inline_agents.disabled
items.multiagent.multiagent_20261001.workflows.enabled.inline_agents.enabled
```

Priya should also remember that `multiagent` itself is null when an agent is single-threaded.